**Disclaimers and legal notices in a Claude summarization product**

A disclaimer or legal notice attached to Claude's legal summaries makes two things clear: AI generated the summary, and legal professionals should review it. The reason for including one is that errors in a summary could lead to legal liability, either for the organization running the system or for its clients. Alongside the notice, the team deploying the Claude API solution should understand the legal implications that such errors carry.